**Our sessions in Claude Managed Agents started behaving differently after a teammate edited the agent. We pass `"agent": "agent_abc123"`. Is a bare ID the only option?**

It is one of three. A plain string ID is shorthand for the agent's latest version, so new sessions pick up edits. The `agent` field of a CreateSession request in Claude Managed Agents (beta, header `managed-agents-2026-04-01`) also accepts two objects:

```json
{ "type": "agent", "id": "agent_abc123", "version": 4 }
```

```json
{ "type": "agent_with_overrides", "id": "agent_abc123", "system": "Answer briefly." }
```

The `agent` object names a specific version, which solves your problem. The `agent_with_overrides` object takes an `id`, an optional `version`, and settings that differ for that one session.